**Q: We already run Kira on our deals. Does Anthropic's diligence-issue-extraction skill replace it?**

It does not. The skill, in the claude-for-legal corporate-legal plugin, says outright that it doesn't replace bulk AI review. If the practice configuration at `~/.claude/plugins/config/claude-for-legal/corporate-legal/CLAUDE.md` shows that Luminance or Kira is in use, bulk contract review and high-volume clause extraction are handed to a separate skill called ai-tool-handoff. The diligence-issue-extraction skill describes itself as being for the "judgment layer." It keeps the nuanced documents: side letters, amendments, and anything the AI tool struggles with.